`tool_call` is the Inference hooks event that puts Claude's tool use in front of a Claude Enterprise organization's AI security server, the HTTPS service that returns allow or deny verdicts. It triggers once a response from Claude contains tool calls and before any of those calls executes. The server gives one verdict, which applies to every tool call in the response. Two settings are required: **Validate tool calls** must be on, and so must **Check prompts and tool calls**, the latter being on by default.